**`sandbox.enabled`, `failIfUnavailable` and `allowUnsandboxedCommands`**

These three Claude Code managed settings govern the local sandbox, which isolates each shell command at the operating system level. `sandbox.enabled` turns the sandbox on for all local sessions, and Anthropic's enterprise guide to securing coding agents (November 23, 2026) treats it as the baseline, meaning an alternative default. The locked configuration, which developers cannot change, forbids running without the sandbox and forbids unsandboxed retries. It relies on `failIfUnavailable` together with this value:

```
allowUnsandboxedCommands: false
```